`project_ids[]` limits `GET /v1/compliance/apps/sessions/remote`, the Compliance API's List remote sessions endpoint, to the sessions of up to 10 projects. It requires exactly one organization and cannot be combined with `user_ids[]`, the filter on a session's owning user. Only IDs of projects whose `is_coordinated` is true are accepted; any other project's ID produces a 400. The response is also a 400 when the named projects hold more than 5,000 sessions between them.

```http
GET /v1/compliance/apps/sessions/remote?organization_ids[]=<org_id>&project_ids[]=<project_id>
```